Recents is the list in Claude's consumer products (such as Claude Free, Pro and Max) where conversations can be selected and deleted in bulk. Getting there takes two actions: hover over the left side of the window, then select "View all". Once in Recents, a user can check several conversations and remove them together with the "Delete Selected" button.